claude-tag-oncall, the oncall plugin for @Claude Tag in Slack, keeps work in one thread: the one Claude was asked in or, in a monitoring channel (a team's standing alerts channel), the thread of the alert or of the message that reported it. One status message is edited in place as steps complete. New replies are reserved for major developments, findings, questions and blockers, plus at most an hourly heartbeat. The single exception is a sitrep cadence a person asked for, where a scheduled run with nothing new posts a one-line "no change since Sitrep N".